**Q: Our growth data is in Amplitude and our engagement data is in Mixpanel. Will Claude in Chrome give me two separate reports that I have to merge?**

No merging is needed. Claude in Chrome can compile metrics from several analytics tools into a single summary. A weekly result might have a User Growth section labelled "Source: Amplitude", with weekly active users for four weeks and the week-over-week change, plus signups and retention. A Feature Engagement section labelled "Source: Mixpanel" could follow, with adoption, onboarding conversion and the top events. At the end, Claude can add a short written recap for your team update, such as "New signups are up 14% week-over-week." You need to be logged into both tools in Chrome.